**Playtesting one lock, playtesting the whole room**

Escape-room designers brainstorm with an assistant that holds their entire puzzle plan. Trying a single lock takes them away for a few minutes; a full playthrough takes close to an hour.

For prompt caching on the Claude API with Claude Fable 5.1 or Claude Fable 5.2, these call for different setups. Where pauses run for minutes, keep the default 5-minute cache warm with keep-alive requests, extra requests that refresh it. Where pauses run toward an hour and few go over, use the 1-hour duration.

On Fable 5.2, Anthropic measured keep-alive at about 4.5% to 19% cheaper than the 1-hour cache, with 10% of turns paused and with a 6-minute pause before every turn. The 1-hour cache came out ahead only with a 45-minute pause before every turn, by about $0.12 USD on a session of 5 bug reports. Set the duration when each design conversation begins.